**Can desktop or browser calls on one toolset run in parallel?**

Two clicks on the same desktop toolset, or two actions on the same browser toolset, won't overlap, and there is no way to make them. A developer looking for a switch that enables parallel execution within a toolset won't find one. One-at-a-time execution is a fixed limitation of Anthropic's beta browser and computer toolsets for the Python and TypeScript SDKs.